Kenji teaches secondary school chemistry and has just finished linking his Gmail account to Claude. He is curious what else Claude could work with, so he has been typing the names of apps he uses into a search engine one by one, hoping to learn whether each can be linked.

Browsing the Connectors directory is quicker. A connector is an integration that links Claude to an outside service, such as Gmail, and the directory at https://claude.ai/customize/connectors in claude.ai is where they are listed. It includes two kinds of entries: verified integrations and community integrations.

Kenji can open the directory and look through both kinds to see what is on offer. When he spots a connector for a service he uses, he can connect it from the directory, the same place he found Gmail.